**Can a model audit each case in a 2,000-item Claude eval for me, and what would that cost?**

It can. This is tier 3 of a case-set audit, the per-case LLM auditor, meant for sets beyond a few hundred items. Run one isolated model call per case with a tight audit prompt, collect a structured verdict from each call, and aggregate the results. A verdict can take this shape:

```
{"case_id": "...", "flags": {"ambiguous": {"flagged": bool, "reason": "..."}, ...}, "overall": "ok" | "review" | "broken"}
```

The cost is roughly N cheap-model calls for N cases, so about 2,000 calls here. If you're auditing on someone else's behalf, give them an estimate and ask before running it. Afterwards, cluster the verdicts by flag type and report the top issues with example case IDs.